New to the team at a wine-pairing recommender, an engineer gets three tickets: fix the product name, add a sign-in callback, and replace the icon. He can't find them all on one screen.

The product is a live Linked billing app in the Claude Platform OAuth beta, and the Claude Console splits these edits across two tabs. **Appearance** holds the name, logo, and homepage; **Settings** holds the redirect URIs.

For the name and callback, he edits the field and clicks **Save changes**. Nothing is saved yet: a dialog box opens, may ask him to prove domains, and ends with **Save and send**, which saves the change and submits it for review. The logo has its own path. Uploading or removing it opens a dialog with **Send to review**, and canceling keeps the old logo. These edits limit new connections to test users until Anthropic approves them.